**Decision guide: does your Claude skill need external tools?**

Anthropic's "The Complete Guide to Building Skills for Claude" asks authors to settle 2-3 concrete use cases before any code is written. Each one records a trigger (the words a user says), a list of steps and a result. Four questions then guide the design.

- What does a user want to accomplish?
- What multi-step workflows does this require?
- Which tools are needed: Claude's built-in ones, or tools reached through an MCP server?
- What domain knowledge or best practices should be embedded?

Compare the answers with the three common categories Anthropic says it has observed: document & asset creation, workflow automation, and MCP enhancement.

**If the goal is consistent, high-quality output** such as a document, presentation, app, design or code, the skill fits document & asset creation. No external tools are required, as Claude's built-in capabilities do the work. Plan for embedded style guides and brand standards, template structures, and a quality checklist applied before finalizing. The guide's example is the frontend-design skill, meant for building web components, pages, artifacts, posters or applications with distinctive, production-grade interfaces. It also refers readers to skills for docx, pptx, xlsx and ppt.

**If the goal is a multi-step process** that benefits from a consistent method, look to workflow automation. **If an MCP server already supplies tool access** and workflow guidance is what you are adding, look to MCP enhancement.

The plan then determines what goes in the skill's folder. SKILL.md, the main file, is required in every case. The other three directories are optional: assets/ holds templates such as `report-template.md`, references/ holds documentation such as `api-guide.md`, and scripts/ holds executable code such as `process_data.py`.